**Q: My agent from the Agent SDK workshop works on mock JSON, and I figured the repo was only ever meant for fake data. Is there a way to use a live service?**

There is. The `anthropics/agent-sdk-workshop` repository isn't restricted to mock data, and it includes a recipe for swapping mock JSON for a real API call: `extend/connect-a-real-api.md`. It sits in the `extend/` directory with the other recipes for extending the repo with your own components. Like the rest of them, it adds no new concepts and applies patterns from the workshop's guided demo and breakouts, so finishing those is the preparation you need before connecting a real API.